**Cost basis report types in TRES Finance**

`COST_BASIS_STACK_PER_ACCOUNT`, `COST_BASIS_STACK_PER_ASSET`, `COST_BASIS_INVENTORY`, `COST_BASIS_ROLL_FORWARD` and `REEVALUATION` are among the cost-basis-related report types listed by the tres-cost-basis skill in the TRES Finance plugin for Claude Code. In that order, they contain inventory lots grouped by wallet, inventory lots grouped by asset, full inventory detail, a period-over-period roll forward, and reevaluation records. The chosen type goes into the `exportFormat` parameter of the `organizationBalance` query that triggers the export:

```json
{
  "exportName": "Cost Basis Stack Per Asset - April 2024",
  "exportFormat": "COST_BASIS_STACK_PER_ASSET",
  "currency": "usd",
  "outputFormat": "XLSX"
}
```